Remote Control is the better pick over a cloud session in two Claude Code situations: the work is already under way in a terminal session, or the task needs something that exists only on your machine. To continue a running session from your phone or a browser, run this inside it:

```
/remote-control
```

From the terminal, you can't push an existing session to the cloud. Your computer has to stay on, with the `claude` process running.